**`BetaWaitTool20261101` (the wait tool)**

`BetaWaitTool20261101` is the wait tool of the Claude beta Messages API. It belongs to `BetaToolUnion`, the union type that lists the kinds of tool definition the API accepts, alongside entries such as `BetaTool` and `BetaMCPToolset`. Anthropic's reference describes it as "The tool that the model calls when it has nothing to do until a running tool call has a result." A `wait` call therefore signals that the model is idle until some other tool call finishes.